# Questions and Answers: Member Records under SCIM in Claude Enterprise

These answers cover Claude Enterprise organizations that use SCIM provisioning, in which members and groups arrive from an identity provider (IdP) through the WorkOS integration.

**How can I tell whether my membership and groups are current?**
Two views are available. For the organization's own view, go to Organization settings > Members and click "Export CSV," which downloads the membership as it stands. For the integration's view, go to Organization settings > Organization and access and click "Manage SCIM," which shows what WorkOS holds for your organization at the moment.

**An employee's email address changed, and the old address is gone from my export. Is that expected?**
Yes. Updating a member's email produces a new member record. The member under the old email is removed, and a new member is created under the new email.

**What happens to people's roles if I turn off group mappings?**
Group mappings enforce roles and seat tiers from IdP groups while they are enabled. Disabling them gives you back the ability to assign member roles and seat tiers manually, and existing members keep the roles that they already have.

**With mappings off, which role does a new member get?**
Each new member is assigned the User role.

**A new member isn't getting custom role permissions after I disabled mappings. What should I do?**
Change that member's role from User to "Custom," the role that enables custom role permissions. For members with custom roles, group membership then determines which capabilities they can access.